To embed a Zoom meeting inside part of a web page, a developer using the Zoom Meeting SDK for Web chooses Component View and starts by creating a client:

```ts
import ZoomMtgEmbedded from '@zoom/meetingsdk/embedded';

const client = ZoomMtgEmbedded.createClient();
```

A full-page meeting in the familiar Zoom interface is Client View, where calls are made on the `ZoomMtg` object instead, as in `ZoomMtg.reRender({ lang })`. This split by entry object comes from the quick-reference table of zoom-meeting-sdk-web, a skill in the partner-built Zoom plugin for Claude, published in the anthropics/knowledge-work-plugins GitHub repository.